**Helm 4.1.0 installed the Claude Managed Agents sandbox chart on GKE without complaint. Doesn't that prove the version is safe?**

A clean install doesn't settle it, because the trouble shows up afterward. On GKE 1.36.3-gke.1767000 or later, Helm versions 4.0.0 through 4.1.0 should be avoided for self-hosted Claude Managed Agents. With them, the sandbox chart (`cma-sandboxes`, which runs the dispatcher and the sandbox pods) installs, yet it can refuse a later `helm upgrade`.

You apply changes to `cma-values.yaml` with such an upgrade, for example:

```bash
helm upgrade cma kubernetes/chart --namespace cma -f cma-values.yaml --wait
```

Your 4.1.0 falls inside the affected range, so on those GKE versions use a Helm version outside it.